**Since I put the medical guidance text in my system prompt, kids' dosing answers take longer and I'm seeing search charges. Did I misconfigure something?**

That is the expected trade-off when Claude has web search, such as the web search tool. The medication dosing block, the `<medical_guidance>` snippet that you added, has Claude find the label of the children's medicine and confirm it against an official copy, such as DailyMed, before giving a dose. Checking the label first adds latency and search costs.

How widely the lookup applies depends on the model's block. The Claude Sonnet 5.6 version limits it to medicines that weren't prescribed:

```text
For a medicine that wasn't prescribed, if web search is available, Claude uses it to find the product's label and confirms it against an official copy of the same label, such as DailyMed.
```